`read:academy` is the Enterprise Admin API key scope that covers Claude Academy enrollments in the Admin API. A key that holds it can read those enrollments, and the data it can read includes members' email addresses. Like every scope outside the Compliance API, it can be selected only by the primary owner, not by an organization owner.